Hannah is a product manager who does not read code. A developer has forwarded her a review of a checkout fix, and she needs one thing from it: whether the change is ready to go ahead.

The review came from the code-review skill in Anthropic's Engineering plugin, part of the repository anthropics/knowledge-work-plugins. That skill ends its report with a verdict, chosen from three options: Approve, Request Changes or Needs Discussion. The last section of its output template reads:

```markdown
### Verdict
[Approve / Request Changes / Needs Discussion]
```

Hannah scrolls to the bottom of the report to find it. The four sections above the verdict are Summary, Critical Issues, Suggestions and What Looks Good. The Summary, a 1-2 sentence overview of the changes and overall quality, gives her brief background.